**Q: Forced tool on Haiku 5.5, still getting two tool calls back. Need exactly one. Fix?**

Turn off parallel calls. In the Claude API, forcing a tool ensures that it is called but leaves Claude free to call others in the same turn. Pass `disable_parallel_tool_use=True`, and put it inside the `tool_choice` object next to `type` and `name`. In the Python SDK, where `tools` is your list of tool definitions and `query` is the user's text:

```python
response = client.messages.create(
    model="claude-haiku-5-5",
    max_tokens=4096,
    tools=tools,
    tool_choice={
        "type": "tool",
        "name": "print_sentiment_scores",
        "disable_parallel_tool_use": True,
    },
    messages=[{"role": "user", "content": query}],
)
```

This relies on forced `tool_choice`, which Claude Haiku 5.5 accepts. Claude Opus 5.5, Claude Sonnet 5.5 and Claude Fable 5.1 respond to a forced choice with a 400 error.